**Q: With the Workday Developer Agent plugin installed in Claude Code, who actually changes my Extend files, Claude or Workday's agent?**

Workday's agent does. Suppose you have a Workday Extend project open in VS Code or Cursor and ask Claude to create, scaffold, edit or fix the app. Claude hands that task to the Workday Developer Agent, Workday's purpose-built agent for Extend development, and the Developer Agent does the file work. Claude's part is to take your request, delegate it, and then summarize what changed. The handoff applies to a project you have open in one of those two editors.